# Code review: a setup script for Claude API federation on Azure

A pull request prepares a Microsoft Entra tenant for Workload Identity Federation (WIF), in which Azure workloads trade an Entra-issued JWT for an Anthropic access token. The script is meant to create the token audience, the app registration that stands for the Claude API. The submitted version has three defects:

```bash
# As submitted: do not use
APP_ID=$(az ad app create --display-name claude-api-federation --query appId -o tsv)
az ad app update --id "$APP_ID" --identifier-uris "https://api.anthropic.com"
```

**Identifier URI.** Entra limits `https://` identifier URIs to domains that your own tenant has verified, so most tenants cannot register `https://api.anthropic.com`. Switch to `api://<APP_ID>`, which Entra accepts everywhere.

**Service principal.** The script stops at the app registration. Entra issues a token only when the audience exists in the tenant as a registration with a service principal. Until it does, token requests return "resource not found in tenant": `AADSTS50001` from the managed identity endpoints and `AADSTS500011` from the Entra token endpoint.

**Token version.** Nothing here asks for v2.0 access tokens. Set `api.requestedAccessTokenVersion=2`.

The corrected script:

```bash
APP_ID=$(az ad app create --display-name claude-api-federation --query appId -o tsv)

az ad app update --id "$APP_ID" \
  --identifier-uris "api://$APP_ID" \
  --set api.requestedAccessTokenVersion=2

az ad sp create --id "$APP_ID"
```

**Scope.** The description proposes running this per service. One registration is enough, because every workload in the tenant can request tokens for it.

**Follow-up for the federation rule.** Record `$APP_ID`. In a v2.0 token the `aud` claim holds the registration's client ID, which is the `<APP_ID>` GUID. The `audience` field of the Anthropic federation rule, the rule that matches token claims, always has to equal `aud` exactly, so it takes that GUID.